**Two models that can only advise each other or themselves**

Only two advisor values work for the most restricted executors in the Claude API's advisor tool, a beta feature in which a model named in the tool definition guides the request's top-level `model`. Those values are `claude-fable-5-2` and `claude-mythos-5-2`. Their 5.1 counterparts, `claude-fable-5-1` and `claude-mythos-5-1`, produce a 400, as does every other model. Forcing the advisor call with `tool_choice` is refused too, so the prompt must prompt the consultation. The executors under this restriction are the same two models, Claude Fable 5.2 and Claude Mythos 5.2.